# Worked example: delivering an MCP server to Claude Tag in an uploaded plugin

An admin named Priya wants Claude Tag, where Claude works in her company's Slack channels, to use an internal metrics MCP server. Her team committed an `.mcp.json` to a repository that Claude Tag was granted, and nothing changed, because Claude Tag doesn't load that file from a repository.

She could add the server as a connector. She also has a skill to distribute, so she chooses the other supported route and puts `.mcp.json` in a plugin, a package of one or more skills, next to its `.claude-plugin/plugin.json` manifest.

Her archive, `metrics.zip`, contains:

```text
metrics/.claude-plugin/plugin.json
metrics/.mcp.json
metrics/skills/query-metrics/SKILL.md
```

This matches an accepted layout: the manifest and `skills/<name>/SKILL.md` folders inside a single top-level folder. The same files at the archive root would also pass. A third layout exists for a single skill, a top-level `SKILL.md` whose frontmatter declares the plugin's components.

Before uploading, Priya finds a leftover copy at `metrics/backup/.claude-plugin/plugin.json` and deletes it. A second manifest gets an archive rejected at upload, as does a manifest that is neither at the root nor inside a single top-level folder.

Her organization settings list **Policy** as its own page, so she opens **Plugins**, clicks **Add plugins**, and chooses **Upload a file**. Without that page, she would have used **Organization settings > Plugins & skills**, then **Add**, then **Upload a plugin**.

Two steps remain. She attaches the plugin from a bundle's page with **Add**, then **Plugin**, and she adds the credential the metrics server needs.